**Watching a name field and a long description arrive**

Picture a schema with a short `name` field and a multi-paragraph `description`. In a stream from the Claude API, the name comes through as one key with its value. The description usually switches to word-by-word delivery after its first 200 bytes. A parser shouldn't depend on exact piece sizes, because they might change. This key-and-value pattern is how JSON outputs (`output_config.format`) are streamed.